Basic SAML Configuration is the part of Microsoft Entra ID where an admin enters the values for Claude single sign-on (SSO). It is reached from the Claude application through **Single sign-on → SAML**. Three values go in:

- **Identifier (Entity ID):** copied from the WorkOS setup flow in Claude's Identity and access settings
- **Reply URL (ACS URL):** copied from the same WorkOS setup flow
- **Sign-on URL:** `https://claude.ai/login`